**Q: I'm new to this. If I connect Voluum to Claude, what sorts of things can it make for me one at a time, and what are the tools called?**

The Claude marketplace listing for Voluum, the performance-marketing tracking and analytics platform, shows six tools whose names begin with `create_`. They are `create_affiliate_network`, `create_campaign`, `create_custom_column`, `create_flow`, `create_integration` and `create_lander`. Going by those names, the objects covered are an affiliate network, a campaign, a custom column, a flow, an integration and a lander. The plugin works in natural language, so you describe to Claude what you want made. It uses your own Voluum OAuth login and acts on your behalf against the live Voluum API.